How long does a credential last, and what maximums apply? An administrator who runs an MCP tunnel in Claude Enterprise, so that Claude can reach an MCP server through it, may need both answers, because tunnels are subject to limits of these kinds. Credential lifetimes and maximums are grouped in one reference topic for Claude Enterprise MCP tunnels, called Limits and credentials. It sits beside the Configuration, Network requirements and Security model topics.